**I've been posting each tool's output back to Claude as its own user message, which seems tidier. Any harm in that?**

Yes, it reduces parallel tool use, which is Claude requesting several tools in one response. In the Claude Messages API, when an assistant turn holds multiple `tool_use` blocks, every matching `tool_result` block goes into one user message. The schematic below uses placeholders for the blocks:

```json
// Wrong: one message per result
[
  {"role": "assistant", "content": [tool_use_1, tool_use_2]},
  {"role": "user", "content": [tool_result_1]},
  {"role": "user", "content": [tool_result_2]}
]

// Correct: all results together
[
  {"role": "assistant", "content": [tool_use_1, tool_use_2]},
  {"role": "user", "content": [tool_result_1, tool_result_2]}
]
```

Collect the outputs first, then append a single message. Link each result to its call through `tool_use_id`, and place the results ahead of any text content in that message.